The alts-brief skill in Anthropic's Claude for Financial Advisors plugin (GitHub repository anthropics/claude-for-financial-advisors) instructs Claude to finish every platform read within the turn in which it was started. A read is one pull of data from one investment platform. The skill's wording is: "Never end your turn with a read outstanding: a slower brief is the fallback, a half-built one never is." Two things are exempt from counting as outstanding: an `IDENTITY MISMATCH` return, and a Step 2 (liquid book) read waiting on the advisor's book-of-record answer. Dispatching the same read again is not an accepted fix for any failure.